**Q: I tested our nightly classification job by sending a few requests to Claude one after another, and each came back quickly. Does that tell me we'll be done by morning?**

It doesn't measure the right thing. For a job with a finish time, the wait that usually matters is the whole job's wall-clock time, meaning real elapsed time from start to finish, measured at production's concurrency. Your test differs on both counts: it timed individual Claude API requests instead of the entire job, and it ran them one at a time. If production keeps many requests in flight together, time the job with that same level of concurrency and compare the total elapsed time with the finish time you need.